When a user or agent needs security reporting, findings analysis, or app management from the StackHawk platform, one skill in the Claude marketplace is described as meant for that kind of query. The phrases "security posture" and "stackhawk api" are among its listed triggers. It comes with the StackHawk API plugin, where it appears under the name "api".